**We already restrict models with `availableModels` in our Claude Code server-managed settings. That covers Claude in Slack automatically, right?**

Don't count on it. Claude Tag's handling of that allowlist depends on your plan. On the Team plan, Claude Tag doesn't apply `availableModels`. On the Enterprise plan, it applies the allowlist in some organizations only, so being on Enterprise is no guarantee.

The list also doesn't work as a promise of availability. Whether or not the allowlist applies, Claude Tag offers only the models it supports, which means a model you put in `availableModels` may not show up in Slack.